A researcher on a Mac works on a lab server that she reaches through a slow jump host. On Friday she sends a message while the server is unreachable. On Monday the message is sitting above the message box, unsent.

Claude Desktop v4.23118.0 (2026-11-05) changed SSH sessions in Code to hold a message that has waited over a day for its host. It stays above the message box until she presses Send now.

The same release improved reconnecting through a slow proxy command or jump host on Mac and Linux: a message or Retry waits up to 90 seconds. That wait applies unless the SSH config sets `ConnectTimeout`, so if her reconnects give up after a different time, she should look for that option in her SSH config.